**Briefing for a Studio Team: Claude's New Creative Connectors**

**What was announced.** Anthropic's Claude changelog introduced connectors that let users attach Claude to the software they already create in. A connector is a link from Claude to a particular outside tool.

**Which tools are covered.** The set spans Ableton, Adobe for creativity, Affinity by Canva, Autodesk Fusion, Blender, Resolume Arena and Wire, SketchUp, and Splice. The announcement shows Claude's connector directory with Blender already connected and Adobe ready to be added.

**For whoever handles samples.** Splice's connector opens its library of royalty-free samples to search from within Claude. A producer hunting for a sample can run that search without switching away from the conversation.

**For whoever handles 3D modeling.** Autodesk Fusion's connector supports both making new 3D models and altering existing ones through conversation with Claude. The feature is available with a Fusion subscription, so anyone planning to use it should confirm that they hold one.

**What to keep in mind when assigning tools.** The Splice connector is a search tool for a sample catalog, and the Fusion connector is a modeling tool. Both belong to the same announcement, yet their jobs do not overlap, since each connector's function follows from the product it reaches.